Parents keep asking a youth soccer league's chatbot about the same sixty-page handbook. The bot runs Claude on Microsoft Foundry, and its developer is tired of encoding the file for each question. He would like to upload it once and refer to it afterward.

The Files API suits PDFs that are used repeatedly: an upload returns an ID, and a `document` block then names it as a `file_id` source. On Microsoft Foundry, PDF support is available for all models through the Messages API, but `file_id` sources need a Hosted on Anthropic deployment. He should confirm his deployment type before relying on this Python block, where `file_upload` is the result of `client.files.upload`:

```python
{
    "type": "document",
    "source": {"type": "file", "file_id": file_upload.id},
}
```

Without a Hosted on Anthropic deployment, he can send the handbook as base64-encoded data in the request itself.